**My script crashes because `delta` is missing for some cases in the plugin eval JSON. I thought every case always had one.**

Not always. In the JSON result of Claude Code's `claude plugin eval`, `cases[].aggregates.delta` is the with-arm score minus the without-arm score, where the two arms are the runs with your plugin and the baseline runs without it. The field is omitted when the case ran only one arm, which is what `--ablation none` does, or when the arms aren't comparable. Treat it as optional.

For identifying and scoring a case, read `cases[].name`, the case's name, and `cases[].aggregates.score`, the mean score of that case's with-arm runs.